Tagging a Claude Managed Agents agent with an owning team, a project code or a release label calls for free-form key-value pairs. There is room for 16 of them; a key may have up to 64 characters and a value up to 512. A 600-character note is too long for one value, but it fits in the agent's prose summary, which allows 2048 characters. Both annotations are optional in `agents.create()`, where the pairs go in `metadata` and the summary in `description`.